**How to track a month-end close with the close-management skill**

The close-management skill belongs to the finance plugin in Anthropic's knowledge-work-plugins GitHub repository. It gives Claude a way to track each task in a month-end close. The skill does not provide financial advice, and qualified financial professionals should review all close activities.

**1. Build the dashboard.** Every task gets one row on a close status dashboard with six columns:

| Task | Owner | Deadline | Status | Blocker | Notes |
|---|---|---|---|---|---|
| [Task name] | [Person/role] | [Day T+N] | Not Started / In Progress / Complete / Blocked | [If blocked, what's blocking] | [Any notes] |

The owner can be a person or a role. Deadlines are written as Day T+N, where T+1 is the first business day after month-end.

**2. Apply the status definitions.** The skill defines five statuses, one more than the template row shows:

- Not Started means that work has not begun, perhaps because the task is waiting on dependencies.
- In Progress means that someone is actively working on it.
- Complete means that it is finished and has been reviewed or approved.
- Blocked means that a dependency, missing data or an issue stops it from proceeding.
- At Risk means that it is in progress but may not meet its deadline.

**3. Meet daily.** A brief standup of 15 minutes is recommended each day of the close period. First walk through the open tasks on the status board and flag any that are behind. Next surface whatever is preventing completion. Then adjust ownership or escalate blockers so that they are resolved quickly. Finally, if any tasks are at risk, assess their impact on the overall close timeline.